# Troubleshooting: Which Model ID Does Claude Sonnet 4.6 Use on My Platform?

**Situation.** An application calls Claude Sonnet 4.6 on the Claude API with `claude-sonnet-4-6`. The team is moving it to Amazon Bedrock and is unsure whether the ID carries over, or whether the model is still offered at all.

**Check 1: Is the ID right for the platform?** Amazon Bedrock is the one platform where the ID differs. There, Claude Sonnet 4.6 has a Bedrock-style ID, while the other five platforms share the plain one.

| Platform | Model ID |
| :--- | :--- |
| Amazon Bedrock (`bedrock-runtime`) | `global.anthropic.claude-sonnet-4-6` |
| Claude API | `claude-sonnet-4-6` |
| Microsoft Foundry | `claude-sonnet-4-6` |
| Claude Platform on AWS | `claude-sonnet-4-6` |
| Claude Models on Google Cloud (Google managed) | `claude-sonnet-4-6` |
| Claude Models on Google Cloud (Anthropic managed) | `claude-sonnet-4-6` |

**Check 2: Are two AWS offerings being confused?** Claude Platform on AWS and Amazon Bedrock are listed as separate platforms. The first uses `claude-sonnet-4-6`, and only the second takes the `global.anthropic.` prefix.

**Check 3: Is the endpoint right?** Amazon Bedrock serves Claude Sonnet 4.6 on `bedrock-runtime`, the endpoint for the InvokeModel and Converse APIs.

**Check 4: Does "legacy" mean the model is gone?** It does not. Claude Sonnet 4.6 is marked "Active (legacy)" and remains available. It was released on February 17, 2026, and the earliest date it can be retired is February 17, 2027. A team already editing its model configuration can use the occasion to evaluate Claude Sonnet 5.6, the current Sonnet model and the migration target that Anthropic suggests.